Firmware, a data uploader and a web dashboard all live in the repository of a hobby weather-station maker. The developer tried a rigid sixty-item checklist for having Claude look over changes, and most items were irrelevant to any given change.

Code review is a high-freedom task in an Agent Skill on Claude Platform. It is like an open field with no hazards, where many paths lead to success. Decisions depend on context and heuristics guide the approach, so the Skill gives general direction in text and trusts Claude to find the best route:

```markdown
## Code review process

1. Analyze the code structure and organization
2. Check for potential bugs or edge cases
3. Suggest improvements for readability and maintainability
4. Verify adherence to project conventions
```

These four steps apply to the firmware and the dashboard alike, and context determines the best approach for each change.